**Q: Haiku 4.5 on the Claude API: cost per token, including caching?**

Claude Haiku 4.5 costs $1 per million tokens (MTok) of base input and $5 / MTok of output. Its prompt caching rates are $1.25 / MTok to write a prompt prefix to the 5-minute cache, $2 / MTok to write one to the 1-hour cache, and $0.10 / MTok for cache hits and refreshes, which read the prefix back.

Suppose a job on Claude Haiku 4.5 uses 2 million base input tokens, reads 10 million tokens from the cache and generates 1 million output tokens. Those items cost $2, $1 and $5, for $8 in total before any cache writes. All prices are in USD.